`Select-String` is the PowerShell filter that the MCP tunnels quickstart for Claude Platform (research preview) uses on Windows to search container logs after startup:

```powershell
docker compose logs mcp-proxy | Select-String "route configured"
docker compose logs cloudflared | Select-String "Registered tunnel connection"
```

It fills the role that `grep` has in the macOS and Linux commands. The `docker compose logs` half of each pipeline and the two quoted search strings stay the same across platforms.